The P-384 key change applies to the TLS (Transport Layer Security) certificates of the Claude API, Claude Console, and claude.ai. Anthropic announced it on December 18, 2026, and said that most clients needed no changes. Action was required in two cases. A client or proxy that uses TLS 1.2 without P-384 had to enable TLS 1.3 (recommended) or P-384 right away. A team that pins Anthropic's certificates had to check its pins.